An executive committee member has ten minutes before a meeting and a long draft policy on staff use of AI tools. She wants to know what it does and whether anything is expected of her. Drafts made with the policy-starter skill, part of the ai-governance-legal plugin in Anthropic's claude-for-legal repository, include an executive summary that covers both points. The skill caps that summary at three paragraphs. Claude is told to use them for three things: what the policy does, whom it binds, and what the reader has to do before it takes effect. The document she is holding is still a draft for attorney review, so the summary describes a policy that has not yet been adopted.